A capability that has not yet joined the standard API can still be used on Claude Platform, provided the request opts in to it. Per-message effort shows the pattern: a Messages API request that sets a new effort level in a `system` message must send `mid-conversation-output-config-2026-07-01`, or it gets a 400 error. The mechanism that opens experimental features and new model capabilities early in this way is the beta header.